128 chunks go into each embedding request in the September 2024 Claude Cookbook guide to Contextual Retrieval. The Python code slices the list of chunk texts into groups of that size and makes one Voyage AI call per group, while tqdm displays how many chunks have been embedded so far. Each call, made through the `voyageai.Client` held in `self.client` of the `VectorDB` class, names the model `voyage-2` and reads the vectors from the response's `embeddings` attribute:

```python
batch_result = self.client.embed(batch, model="voyage-2").embeddings
```